An HR systems developer, Nadia, shrank a long benefits handbook to a one-page rule list so that her Claude API agent's deciding call stays cheap. One test case failed over a missing exception, and she plans to paste that clause in and ship.

The Claude Cookbook's "Cost Optimization on the Claude API" (August 9, 2026) warns against trusting that patch. In task decomposition, where cheaper models gather facts and a short-context call decides, flattening a manual into a rule list is where accuracy is given up. Its claims agent, with Haiku subagents and a Sonnet decider, missed one claim because the rule card omitted an exception. Adding the clause back would pass the eval, but the manual carries dozens of similar carve-outs, and the next claim would find the next one. Sonnet at medium effort with auto caching, the single-model configuration, scored 10/10. If Nadia's handbook is similarly full of exceptions, her patch fixes only one.